**Marketplace default inheritance for installation settings**

Inheritance supplies the organization-wide installation value for a Claude Enterprise plugin that has none of its own, which is how a plugin created through the Plugins API starts out. The value is the marketplace's default, or `not_available` (hidden) where no default has been set. While it comes from the marketplace default, the plugin shows `organization_installation_preference_inherited: true`. Giving the plugin its own organization-wide value stops inheritance, and removing that setting restores it.